Some models require data retention, and Anthropic calls them Covered Models. A company that reaches Claude through a vendor's product can have its requests to those models handled under the vendor's Legacy zero data retention (Legacy ZDR) arrangement, once Anthropic approves the application that the company filed from the vendor's link. That benefit is named the data retention exemption. Approval can also bring Enterprise Frontier Safeguards, which is in beta, to the same requests, although that part depends on whether the vendor offers support for it.